"Get more of them right, but don't raise my bill," says the owner of a bakery whose custom cake orders are parsed by Claude. The developer needs the tuning loop to respect both halves of that request. In the `/claude-api hillclimb` workflow, which reruns a fixed eval after every change, the `goal` entry of `_state.json` captures it:

```json
{ "goal": {"target": "pass", "direction": "higher", "hold": ["cost_usd"]},
  "metrics": [{"id": "pass", "kind": "binary", "label": "Pass"}],
  "perf_fields": [{"id": "cost_usd", "label": "Cost", "unit": "$"}] }
```

Here `target` matches an id in `metrics`, `direction` says that the pass rate should go up, and the value in `hold` matches an id in `perf_fields`, the list of performance measures. The loop picks its best round against this goal, and does not blindly follow the report's headline metric.